**Q: A few of my commerce agent eval cases can't run yet. I figure the clean thing is to delete them and re-add them later, right?**

No. The commerce-evals skill in the commerce-builder plugin (anthropics/commerce-agents) says that a case which cannot run yet stays in the suite and carries a `skip` field with its reason, rather than being deleted:

```json
"skip": "<reason, when a case cannot run yet>"
```

Two other case fields serve reporting. `priority` takes critical, high, medium, or low, and `difficulty` takes easy, medium, or hard. The skill includes them so that a report can say which failures matter.